**We're thinking of using Azure Key Vault with self-hosted Claude Managed Agents. What does that change about where secrets go and how they're removed?**

The secret manager feature is optional, and the hosted service doesn't have it. With it, your server stores the secrets of new vault credentials in your own secret manager instead of the database.

Removal is where it differs from what you may be used to. On the hosted service, archiving a vault or credential purges its secrets. In Azure Key Vault, and in AWS Secrets Manager too, a deleted secret stays recoverable until its recovery period ends. A secret also remains if deletion in the secret manager fails, even though the archive or delete request succeeds.